`created_at` and `updated_at` are timestamp attributes in the `items` of the `anthropic_beta_memories` data source, which lists a memory store's memories in the Anthropic Terraform provider. Both use RFC 3339 format: `created_at` is when the memory was created and `updated_at` is when it was last changed. To find out who made that last change, look at `created_by` on the memory version referenced by the item's `memory_version_id`.